An engineering operations lead publishes an internal plugin catalog called `acme-tools`, and found that a teammate had added a fork under the same name. Declaring the marketplace in managed `extraKnownMarketplaces` handles this. Claude Code 2.1.321 (November 9, 2026) changed that managed setting in three ways: a declared name can't be added from another source, an entry from elsewhere is hidden, and plugins that the declared marketplace lists are reinstalled from it. The release also covered what happens to the teammate's existing setup when the declared marketplace takes over from an undeclared source. Saved data is set aside for the period given by `cleanupPeriodDays`. Options and secrets are set aside until this command is run:

```
claude plugin restore-set-aside
```

She should warn affected users about both points, since the saved data is held only for that period.